A subagent in Claude Code works in a separate context window containing its own system prompt, the tools and the user's `CLAUDE.md`, but not the main conversation. It runs its own turns and hands back only its answer, meaning whatever it chose to report; the rest is thrown away when it finishes. Lacking the conversation, it sometimes re-reads things the main session already had, and it pays for its own turns meanwhile. That makes it mere overhead for a small job and worthwhile for one that produces lots of output not worth keeping, like going through a log.